**Giving a whole marketplace one default installation setting**

An organization can set a single default that applies to every Plugin in one of its own plugin marketplaces that has no installation setting of its own. That default becomes the organization-wide setting of those Plugins, and Plugins that join the marketplace afterward receive it as well. The beta Claude API call for this is Update Plugin Marketplace:

```
POST /v1/organizations/plugin_marketplaces/{marketplace_id}
```

To read a marketplace by ID without setting anything, a client sends `GET` to the identical path, which is the Get Plugin Marketplace endpoint.